Five statistics describe the spread of every metric across a peer group: the maximum, the 75th percentile, the median, the 25th percentile and the minimum. They appear beneath the operating figures and again, as an identical set, beneath the valuation multiples. In the output template they are Excel formulas, written `=MAX`, `=QUART` (quartile, used for both percentile rows), `=MEDIAN` and `=MIN`. This statistical summary is part of the comparable company analysis built by `/comps`, a command in Anthropic's anthropics/financial-services repository.